**Leaving `alwaysStartWithDefaultModel` unset**

With `alwaysStartWithDefaultModel` unset, Claude Desktop on third-party (3P) uses the default model and its starting effort level only until a user picks a different model or effort level. It remembers that choice and starts the user's new conversations and sessions from it. Project pages are an exception in Claude Desktop 20.12914.0 or later: a model picked on a project's page applies only to the chats and tasks that the user starts there.